**Q: If agents get checked into the repo and synced with `ant apply`, do I define Claude sessions as files too?**

No, because sessions are a different kind of resource. Agents and environments change rarely, which is why they suit files and Anthropic's `ant` CLI. Sessions are dynamic, and your application drives them through the SDK while it runs.

The work follows four steps. The app creates a session per task with `sessions.create()`, streams its events with `events.stream()`, reacts to tool calls as they arrive, and integrates the result into the product. `events.send()` is the other typical call. The CLI reaches the same API, so sessions aren't off-limits to `ant`, but per-task and per-turn calls belong in application code.